Nothing connects, and the new private link is missing from the list of servers an agent can use. That is the symptom facing a developer of a museum's collection-lookup assistant, who deployed everything inside the museum's network and supplied the token correctly.

The likely gap is a CA (certificate authority) certificate. With MCP tunnels on Claude Platform, currently in research preview, Anthropic verifies the inner TLS connection to the proxy in the customer's network against the CA certificates registered on the tunnel. A tunnel with no active certificate cannot accept connections. It also stays out of the agent MCP server picker in the Claude Console until a certificate is registered.

The fix is to open the tunnel's detail page, check **Certificates**, and register one with **Add certificate**, which takes the admin role. With programmatic access set up, the tunnel stack generates and registers the CA certificate automatically.